**Automatic triage for new requests (Claude Tag)**

Automatic triage in Claude Tag is a standing role rather than a schedule: Claude answers, deduplicates, and routes requests as they arrive in a Slack channel. The opening words "remember for this channel" save the instruction to channel memory, so it applies to everyone's threads.

```text
@Claude remember for this channel: when someone tags you on a request, check whether it duplicates something already reported, answer it directly if the answer exists, and otherwise route it to the right owner with a one-line summary.
```